A junior associate opens a complaint and finds a count that appears nowhere in the list of ready-made element checklists he has been using. He worries that the chart can't be built. The element template library in the claim-chart skill, part of the Litigation Counsel plugin in Anthropic's claude-for-legal repository, anticipates this gap. It describes itself as not exhaustive and says it covers only the recurring counts, such as breach of contract, negligence and fraud. For a count outside the library, the direction is to map directly from the jury instruction, the statute, or the allegations in the complaint. The associate can therefore build the chart without a template, working from one of those three documents.